**Network requirements of the Box connector in Claude Desktop**

The Box connector, which lets Claude Desktop on third-party inference work with Box content through Box's remote MCP server, has a network requirement on each device. Outbound HTTPS access must be available to three hosts: `mcp.box.com`, `account.box.com`, and `api.box.com`. The requirement applies to the devices themselves, since each device talks to Box directly.